The dropdown in a coworking-space operator's internal tool should offer everything that staff could cap on a Claude workspace. It shows only the one model family that somebody capped last month.

The tool reads the default workspace listing of the Claude Rate Limits API, which returns overrides only and skips any rate limit group the workspace hasn't customized. Adding `include_inherited=true` returns the groups that limits can be set for, each with its `rate_limit_id`. In the Python SDK, with Admin API credentials:

```python
import anthropic

client = anthropic.Anthropic()

for entry in client.organization.workspaces.rate_limits.list(
    "wrkspc_01JwQvzr7rXLA5AGx3HKfFUJ",
    include_inherited=True,
):
    print(entry.rate_limit_id, entry.group.type, entry.models)
```

The ID printed for the chosen group goes into `POST /v1/organizations/workspaces/{workspace_id}/rate_limits/{rate_limit_id}` to create the workspace's first override on it. That update isn't available on Claude Platform on AWS.